**Signing in to a gateway that has no private address**

Some organizations number their internal network from public IPv4 space they own, so their self-hosted Claude apps gateway has no private address and Claude Code's `/login` would refuse it. Declaring the owned block allows sign-in when gateway and developer machine are both inside it. This is meant for internal networks only: a gateway that Claude Code trusts can deliver settings that run commands on laptops, so it must stay off the internet. The managed setting is `gatewayInternalNetworks`, honored from Claude Code v2.1.268 and ignored by older versions, which keep the private-address rule.